**Stuck above the trigger**

A prompt that never falls back below its `input_tokens` trigger (the default) can cost the prompt cache turn after turn. In the Claude Messages API, async tool results can cause this, because context editing leaves async calls and their results untouched even when the calls have ended. Each fresh ordinary result may then push out an older one, invalidating the cache again. The strategy doing the clearing is `clear_tool_uses_20250919`, and the setting that makes it remove results in bigger batches is `clear_at_least`.